**Q: Every dashboard our prototype generates looks like every other AI-built site. Is this a sign that Claude Opus 4.5 is weak at frontend work?**

No. Claude Opus 4.5, like Claude Opus 4.6, can build complex, real-world web applications, and its frontend design is strong. What you are seeing is a default. When a prompt gives no design direction, models can fall back on generic patterns, and users have a name for the result: the "AI slop" aesthetic. The remedy is guidance in the system prompt. Anthropic's sample frontend prompt names the tendency openly before it asks for something better:

```text
You tend to converge toward generic, "on distribution" outputs. In frontend design, this
creates what users call the "AI slop" aesthetic. Avoid this: make creative, distinctive
frontends that surprise and delight.
```

Those lines are the opening of a longer snippet that goes on to give specific design instructions.